`claudeAiImport` is an object-valued key in Claude Desktop on 3P (third-party deployments), available since 1.10628.0. It lets users import Claude.ai chats and projects, along with earlier Claude sessions on the device. Its five child attributes are `enabled`, `allowedOrganizationUuids`, `automatic3pImport`, `exportEnabled`, and `bannerBehavior`. The last one controls the prompt to import on a new chat or task, provided import is enabled. It takes `off`, `detect` (the default, which prompts if earlier Claude sessions are found), or `show` (which always prompts).

```json
{ "claudeAiImport": { "enabled": true, "bannerBehavior": "show" } }
```